**Q: Starting from nothing, what are the steps to get plugins working in my own project with Claude Code?**

The plugins README in the anthropics/claude-code repository lists three steps. First, install Claude Code globally:

```bash
npm install -g @anthropic-ai/claude-code
```

Second, navigate to your project and start Claude Code:

```bash
claude
```

Third, install plugins from marketplaces with the `/plugin` command, or configure them in the project's `.claude/settings.json`.

One warning applies to the first step: the same repository's main README marks installation via npm as deprecated. It recommends `curl -fsSL https://claude.ai/install.sh | bash` on MacOS/Linux and `irm https://claude.ai/install.ps1 | iex` on Windows instead.